**Q: Is it true the IRC's technology lead recommends cross-functional teams for AI projects instead of leaving it to one person?**

That is accurate. Kristy Crabtree, the International Rescue Committee's (IRC) Global Lead of Technology for Programs, told Anthropic that where an organization can get a cross-functional team together, it will build something better than one person would have built alone. She gave a second reason as well: people buy into the process because they developed their own judgment as part of it. Crabtree offered this as advice to other organizations starting with AI, in a conversation about the IRC's Burkina Faso pilot that used Claude to create offline health-data dashboards.